The `leave-tracker` skill, part of Anthropic's employment-legal plugin in the anthropics/claude-for-legal repository, is intended for weekly use. It is also meant to be run at any other time the attorney needs to find out which employee leaves have deadlines coming up. Its description names three kinds of deadline in particular: designation, certification, and exhaustion.